**Q: Am I right that the Rula Connector for Claude lets me narrow down mental health providers by both what they specialize in and who my insurer is?**

Yes, those are the two search criteria that Rula names. With the Rula Connector added to Claude, you can search by specialty and by insurance carrier, then browse licensed mental healthcare providers who fit your needs. Rula says these providers can see you "as soon as tomorrow." Treat that timing as Rula's claim about the earliest case, because Rula also states that availability varies by location and insurance. Where you live and which carrier covers you can therefore change which providers are open to you and how soon you can be seen.